**Q: Datadog host tags via the API: which endpoints?**

Two paths cover them, according to the Datadog REST API reference in the `datadog-api` skill of Anthropic's claude-tag-plugins repository. `GET /api/v1/tags/hosts` returns all tags by host. To work with the tags of a single host, add that host to the path as `/api/v1/tags/hosts/{host}`, which accepts four HTTP methods: `GET`, `POST`, `PUT` and `DELETE`.

```
GET                  /api/v1/tags/hosts          # all tags by host
GET/POST/PUT/DELETE  /api/v1/tags/hosts/{host}   # tags for one host
```

Both are v1 endpoints. The reference lists only `GET` for the all-hosts path, and it lists the write methods on the per-host path.